**Archived tag keys and archived values compared**

An archived tag key restricts the Claude Admin API's beta project tag endpoints in two ways: no project can receive a new value for it, and no values can be added to its list. Removing its value from a project remains possible. An archived value has a narrower restriction, which is that it can't be set on a project that doesn't already have it.